**Amazon Bedrock and other cloud providers: eligibility for Claude Opus 5.6 with zero data retention**

Amazon Bedrock customers have a second party that can confirm their eligibility to use Claude Opus 5.6 with zero data retention: AWS can do so, in addition to Anthropic. The general rule for any organization using Claude through a cloud provider is to ask its account team whether zero data retention is available for the model there. Unless Anthropic has confirmed eligibility, the organization uses Claude Opus 5.6 with 30-day retention. An organization running a platform for its own customers follows the platform rules first.